**Q: Hi! I'm building a little tool to manage device profiles for our Zoom Rooms, all the way from creating them to deleting them. Which OAuth scopes go with each call?**

Five endpoints cover device profiles in the granular scopes reference of the partner-built Zoom plugin, which lives in Anthropic's knowledge-work-plugins GitHub repository. Each scope is listed with both an `:admin` and a `:master` suffix.

- List device profiles uses `zoom_rooms:read:list_device_profiles`.
- Get a device profile uses `zoom_rooms:read:device_profile`.
- Create a device profile uses `zoom_rooms:write:device_profile`.
- Update a device profile uses `zoom_rooms:update:device_profile`.
- Delete a device profile uses `zoom_rooms:delete:device_profile`.

A complete scope string includes the suffix, as in `zoom_rooms:write:device_profile:admin` for creating a profile or `zoom_rooms:delete:device_profile:master` for deleting one.